**Overloads and rate limits don't switch models**

Suppose a Claude Messages API request with `fallbacks` set hits a rate limit, an overload or a server error on the requested model. The app receives that error as it normally would, and no other model is tried. The event that leads to a second model is a refusal from a safety classifier, and even then a refusal in an excluded category isn't retried. This is the trigger rule of server-side fallback, which is in beta.